**Product wants our Claude Managed Agents assistant to behave differently starting next week. My plan is to create a second agent and swap the ID in our app. Sensible?**

Update the agent you already have. In Claude Managed Agents (beta), the way to change an agent's behavior is `POST /v1/agents/{id}`, and creating a new agent for the purpose is the pattern to avoid. An update that changes the agent bumps its version, and your app keeps using the same ID.

Check first how the agent is managed, because there is one exception. If it is defined in a file and synced with the `ant apply` CLI command, edit that file and re-run `ant apply`. Don't send the update request yourself in that case: an update made outside the files makes the next `ant apply` refuse to run.